**Which computer use actions carry no arguments, and how should I annotate `input` for them?**

Four tools in the beta computer toolset of the Anthropic Python and TypeScript SDKs have no input fields: `screenshot`, `cursor_position`, `left_mouse_down` and `left_mouse_up`. They still have input types, and you annotate with those as you would for any other tool on `BetaAbstractComputerToolset20260801`. Every computer input type, empty or not, comes from one module per language: `anthropic.types.beta` in Python and `@anthropic-ai/sdk/resources/beta` in TypeScript.

```python
from anthropic.types.beta import (
    BetaComputerCursorPositionInput,
    BetaComputerScreenshotInput,
)
```

```typescript
import type {
  BetaComputerCursorPositionInput,
  BetaComputerScreenshotInput
} from "@anthropic-ai/sdk/resources/beta";
```

Types with fields, such as `BetaComputerLeftClickInput` and `BetaComputerKeyInput`, are imported from the same place.